A postdoc has just found a tiny counterexample to the general statement her proof leaned on. Oddly, the particular result she cares about keeps coming out right in every numerical case she has tried. She wonders whether to throw the whole thing away.

Pattern 40 of the verifier patterns in the math-olympiad plugin (anthropics/claude-plugins-official, file `verifier_patterns.md`) covers this outcome. The pattern, called "One-line-proof-too-clean", says that when the general lemma dies but the specific conclusion survives numerically, there is hidden structure. The verifier should find it, because the real proof goes through that structure and not through the false lemma.

In the file's example, "rank depends only on monomial support" is false in general, while the specific case holds because sgn(π) = f(S)·g(T) factors. The postdoc's next job is to find what is special about her own objects.